**Q: I work on mobile onboarding and I'm always looking for real examples. Has any Claude customer seen retention improve because the model could read more text at once?**

Juno, an AI health assistant for people with chronic illness, reported exactly that. Its onboarding runs to about 50 slides of personal history. Once Claude Opus could take in the full onboarding in one pass through its large context window (the amount of material a model can take in at once), next-day retention rose by 10%. Anthropic's case study on Juno puts that increase across 4,000 users. It came from the same move from Claude Sonnet to Claude Opus that, by Juno's account, lifted first-conversation conversion by 3 to 4%.